# How to connect an Azure managed identity to the Claude API in the Claude Console

Workload Identity Federation (WIF) lets an Azure workload trade a token issued by Microsoft Entra ID for a short-lived Anthropic access token. Three Anthropic resources make that possible: a federation issuer describing your Entra tenant, a service account, and a federation rule that matches the token's claims. These steps assume your audience app registration, the Entra app that represents the Claude API, emits v2.0 tokens.

1. **Start the wizard.** Open the Workload identity page at `platform.claude.com/keys/workload-identity`, click **Connect workload**, and choose the **Microsoft Entra** tile. The wizard creates all three resources. The Admin API accepts the same values if you would rather send them there.

2. **Change the token issuer version.** The **Token issuer** selector starts on v1, a default meant for tenants whose existing registrations emit v1.0 tokens. Switch it to **v2.0 (login.microsoftonline.com)**.

3. **Use discovery mode.** Entra publishes an OpenID Connect (OIDC) discovery document at the tenant-specific issuer URL, so the issuer's `jwks` setting is `{ "type": "discovery" }`. One issuer record covers one tenant, and a second tenant needs a record of its own.

4. **Fill in the rule.** Match the `oid` claim to the managed identity's object ID and the `tid` claim to your tenant ID. Set `audience` to the client ID of the audience app registration, a GUID. Decode a real token and copy its `aud` value exactly.

5. **Raise the accepted token lifetime afterward.** The Microsoft Entra tile creates the issuer with `max_jwt_lifetime_seconds` at `7500`, and the wizard has no field for changing it. Once the wizard is complete, open the **Issuers** tab on the Workload identity page, edit the issuer, and set `86400`, the value managed identity workloads need. An Admin API update to the issuer does the same job.